**Something else is listening on 8080. Does that affect mock SSO?**

*I have another dev server on port 8080, and I want to try the console on my self-hosted Claude Managed Agents Compose stack. The stack uses 8400, so no clash?*

There is a clash. The console needs single sign-on, and restarting the stack with the release's mock sign-in provider requires port 8080 to be free. Release the port, then run this in your `docker compose` terminal, not the `ant` one:

```bash
export COMPOSE_FILE=docker-compose.yml:docker-compose.oidc.yml
docker compose up --build -d
```

The `export` applies to that terminal alone, so repeat it in each new terminal you open for `docker compose`. Stick to throwaway data, because the mock provider hands an administrator's token to anyone who reaches it.